**Some tunnel calls still fail after the first host was fixed**

Failures that continue after you fixed the first Docker Compose host of a Claude Enterprise MCP tunnel can come from another host. One that was added with an incorrect domain or ID goes on accepting calls that it can't complete. When the server certificate is your own, each of those hosts needs a corrected `TUNNEL_DOMAIN` or `TUNNEL_ID` in its `.env`, plus a stored connect token for a new ID. Roll the change out singly to every host where the file or token differs from before.